Filling out a PDF form in the research-agent demo of anthropics/claude-agent-sdk-demos starts with reading forms.md and following its instructions. Advanced features, JavaScript libraries and detailed examples are found in a different file, reference.md. Both directions come from the overview of the `pdf` skill's SKILL.md, which itself keeps to essential operations using Python libraries (pypdf, pdfplumber and reportlab among them) and command-line tools such as pdftotext and qpdf.